**I'm a postdoc working on my own. I assumed Claude for Life Sciences is only sold to big pharma under enterprise contracts. Am I out of luck?**

No, it is open to individuals as well as companies. A single researcher can use Claude for Life Sciences features and tools from a Claude Pro, Claude Max or Claude Ultra account. If your lab or group wants access as a team, the route is Claude for Work. Anthropic's Sales team is the contact for questions about Claude for Life Sciences for enterprise. As a postdoc working alone, you would use one of the three individual accounts.